**Q: A colleague told me the StockPilot daily sweep dropped from over a hundred tool calls to a handful of scripts. Is that accurate?**

It matches the workshop's measured results. In StockPilot, Anthropic's Code with Claude 2026 workshop on decomposing an inventory agent, task F1 is the daily low-stock sweep. Before decomposition it took 488 seconds and 102 tool calls. Afterward it took about 100 seconds and 3 scripts. In the workshop's suggested path, the change for F1 is to drop the data-dump tools so that the agent uses Bash over the inventory CSV files. To check it on the working copy:

```bash
uv run evals --agent starter --task F1
```